**Storage destinations** is a list on the Claude Console's Data retention page, reached by selecting **Organization** at the top. A storage destination is the Console's record of a bucket that you use for customer-owned storage in Enterprise Frontier Safeguards (EFS), a beta feature. Click **Connect storage** under that heading to create one. If you started the dialog earlier and left it unfinished, click **Finish setup** to pick it up again.